**How do I tell whether Claude Code's sandbox failed to start, and why?**

Type `/status`. If the Bash sandbox failed its startup check, you'll see a **Sandbox not running** line that gives the reason. That line requires Claude Code v2.1.327 or later, so on an older version its absence doesn't tell you the sandbox is healthy. The check is worth making because, by default, a failed startup check leaves Claude's commands running unsandboxed. One cause is bubblewrap, a program the Linux and WSL2 sandbox uses, not being installed. You can also type `/sandbox` to confirm that sandboxing is on and that the programs it needs are installed.